**I turned Auto-memory off in `/memory` and it didn't take in one of my projects. Bug?**

*That project has its own setting for it, if that matters. I also can't tell whether the switch is for this project or more than that.*

The project's own setting likely does matter, and Claude Code 2.1.359 (January 5, 2027) dealt with both of your points. After that release, turning off the Auto-memory switch in `/memory` worked in a project that has its own setting. The switch also began stating which projects it covers, so you can read its reach before flipping it. Confirm that you're on 2.1.359 with `claude --version`, then open `/memory` and turn it off again.